A data-migration agent moves records between two inventory systems through dozens of tool calls. Since its upgrade from Claude Fable 5 to Claude Fable 5.1, operators report that the screen stays still for minutes. When the final message arrives, it mentions only the last table copied.

This matches a known default. During long tool-calling turns, Claude Fable 5.1 writes fewer user-facing updates than Claude Fable 5 does. The difference grows at higher effort (the setting that trades intelligence against latency and cost) and in longer tool chains. A closing message covering just the last step is part of the same pattern.

The developer works through three steps in order. First, confirm that the client receives progress updates, since they are empty under the default `thinking.display` of `"omitted"`. Second, remove prompt lines that suppress narration. Third, if more is still wanted, add a short system prompt line requesting updates and a recap.